Rachel, a release manager, runs several Claude Code sessions at once, and a message sent from one of them is being held instead of reaching her VS Code session. Later that day, an error tells her that her session is no longer accepted by the gateway her company uses.

Claude Code 2.1.333 added controls in VS Code for both moments. Held messages from other sessions now come with three buttons: Deny, Deliver and Always deliver. Rachel can refuse the message, let it through, or pick Always deliver. For the second problem, the error shown when the Claude apps gateway no longer accepts a session now includes a Sign in link, so she can follow it directly from the error.